The head of product at a developer tools firm asks whether it is worth having product managers learn to build on the platform they manage, given the time it takes. Jess Yan, Claude Managed Agents product manager, calls the result of doing so a two-pronged payoff and her biggest unlock, in "Product development in the agentic era." The first prong comes during design: being able to build easily against her own product raises the ceiling on what she can imagine shipping next. The second arrives after launch: once the product is live, the same development muscle lets her automate the long tail of operational work that used to stall in her backlog. She notes that her prototypes were initially just for shaping the product and later began changing her day-to-day work too.